**Lowering the $50 cap on DMs from Slack members without a Claude account**

An organization that wants members without a Claude account to spend less than $50 each in one-to-one DMs with Claude Tag can lower one value. Any amount under $50 becomes the point where each such member's DMs stop, and a value of 0 keeps these DMs off the organization's bill entirely. The same value governs every channel that lacks its own limit, so changing it affects those channels too. The setting is the **Default spend limit**, found on the Claude Tag usage page at `claude.ai/admin-settings/usage/claude-tag`.